The chief compliance officer of a registered investment adviser is asked by the firm's owners which Claude plan to buy. The advisors want help with meeting prep and follow-up, and the officer wants to know whether Anthropic points firms like theirs to a particular plan.

Anthropic does. For registered investment advisers using Claude for Financial Advisors, its suite of connectors and workflow skills announced on September 14, 2026, Anthropic recommends Enterprise plans. The stated reason is that Enterprise includes the audit logs that support recordkeeping.

The next step depends on what the firm already holds. With an Enterprise license, the firm opens Cowork, finds "Claude for Financial Advisors" in the plugin browser, installs it and follows the guided setup. Without one, the firm requests a license through Anthropic's form, and an Anthropic team member reaches out with next steps.